**I keep hearing "noise floor" in discussions about evaluating Claude prompts. What exactly is it, and which run do I compute it from?**

The noise floor of an eval is the half-width of the paired-difference 95% confidence interval on your target metric. It is taken at the current n × R, where n is the number of cases and R is the number of reps (repeated runs of each case). A measured difference smaller than that half-width can't be separated from noise.

Compute it from the baseline run, using the rep count that the baseline actually ran with. If your baseline ran each case twice, R is 2, even if you intend to run more reps later.